**Q: Vendor says their AI is safe. Enough for triage?**

Not under the use-case-triage skill of the ai-governance-legal plugin in Anthropic's claude-for-legal repository. The skill holds that vendor representations don't substitute for the company's own impact assessment, and it tells Claude to flag this with the following message: "The vendor's position doesn't substitute for your own assessment — especially for anything in the elevated or high tier." The tiers are the governance tiers that the skill assigns to a use case (Standard, Elevated or High), as set in the plugin's CLAUDE.md practice profile. The warning carries the most weight for use cases in the Elevated or High tier.